**How can we tell which Claude Code skills nobody actually uses?**

Use telemetry. Turn on Claude Code's OpenTelemetry logs exporter and set this environment variable:

```bash
OTEL_LOG_TOOL_DETAILS=1
```

Without it, skill names are redacted; with it, they are recorded verbatim. Then look at the `skill_activated` event, which logs each invocation of a skill. Two of its values answer your question:

- `skill.name` identifies the skill that ran.
- `invocation_trigger` tells you what invoked it: a command, Claude, or a nested skill.

Comparing those records with the skills in your repository shows which ones to consolidate and which to retire. Trimming them helps in a large codebase, where Claude chooses from the names and descriptions of all discovered skills.